**I've been hunting for a settings ID to put in the URL when I fetch Compliance Settings from the Claude API. Do I list them first and pick one?**

No ID is needed. Compliance Settings, the resource that shows whether the Compliance API is enabled, is a singleton in the Claude API. Each organization has exactly one, so it is addressed without an identifier. The complete path is:

```
GET /v1/organizations/compliance_settings
```

Nothing follows `compliance_settings` in that path, and no organization ID appears in it either. The response describes your organization's single Compliance Settings object, and its `state` field carries the enabled or disabled value.